Legal, Finance and Security at a cosmetics brand already spent time assembling company details, and Anthropic approved the company. Months later, the brand adopts a vendor's Claude-powered product-copy tool. That vendor sends a link asking it to apply for zero data retention or Enterprise Frontier Safeguards (EFS, in beta), and the developer starts drafting the same requests to the same teams.

Those requests aren't needed. A company that Anthropic has already approved skips the application in the Verification Portal, Anthropic's site for applying to programs. The developer opens the vendor's link, signs in to the company's organization, and clicks **Link profile** to link the organization to their user profile at the vendor. From there they go straight to the Finish setup step. The link lasts about an hour, so it is best to ask the vendor for a new one when ready.